**What if someone hijacks our defensive agent? How do we limit the damage?**

Anthropic's Zero Trust for AI agents guide warns that attackers who compromise defensive agents gain powerful capabilities, and it sets out two relevant safeguards. The first is verified integrity: defensive agents should run in hardened environments with strong integrity verification, to ensure they have not been compromised. The second is limited blast radius, which constrains what they can do. Even trusted defensive systems should operate with least privilege, and automated response capabilities should be scoped to specific actions with clear boundaries.